**Is there a dial for how hard Claude Opus 5.6 thinks? What are the settings, and what do I get if I set nothing?**

The dial is the effort level, which you pass as `output_config.effort` in a Messages API request. On Claude Opus 5.6 it controls the amount of thinking and takes one of five values: `low`, `medium`, `high`, `xhigh`, or `max`. A request with no effort setting runs at `medium`, the default. This Python call asks for one step above the default:

```python
client.messages.create(
    model="claude-opus-5-6",
    max_tokens=16000,
    output_config={"effort": "high"},
    messages=[{"role": "user", "content": "..."}],
)
```

Claude Opus 5.6 can't run with thinking disabled, so `low` is the value to choose when you want as little thinking as possible.